**Handover note: the half-finished EFS application**

Tomas, you're taking over our application for Enterprise Frontier Safeguards (EFS), the beta program that we apply for in Anthropic's Verification Portal from Claude Platform. Most answers belong to other teams, so chase them today.

*Received so far*

- Legal sent our legal name and addresses, plus the registration country, number and date. They still owe us the majority owner and any record of ownership.
- Finance sent our number of employees with its source. One publicly available figure is the minimum, and revenue, valuation or funding raised would also have qualified.

*Still open*

- Product has to say whether people outside the company use anything that we built on Claude and whether they can prompt the model. We need a link and a short description as well.
- Security proposed a contractor's address. On Claude Platform the security contact must be on our email domain, and the contact has to be reachable 24/7.
- Cloud admins listed the IDs of our other Claude organizations, AWS accounts and Azure subscriptions that use Claude. Ask them for project numbers for the Google Cloud projects. Have them mark each account as internal use or customer use, because the portal can ask when you link it, and a later change can take a support request.

*Yours personally*

Bring a government ID and a selfie if you haven't verified your identity in the portal.

*After submitting*

Confirm that the page reads **In review**. It shows when to expect a decision and anything to answer or retry. A message that our organization isn't eligible yet means the portal sent nothing and no decision follows. If **Set up organizations** or **Accept terms** appears in place of the application, we're already eligible, so go to Finish setup.